Claude Opus 5 can be reached through seven platforms:

1. Claude API
2. Amazon Bedrock
3. Amazon Bedrock (bedrock-runtime)
4. Claude Models on Google Cloud (Google managed)
5. Claude Models on Google Cloud (Anthropic managed)
6. Microsoft Foundry
7. Claude Platform on AWS

The model holds legacy status, meaning that it remains available while Claude Opus 5.6 serves as the current Opus model.